**In what order does Claude receive tool information?**

Five parts appear in sequence when a Claude API request includes `tools`. An opening line announces that a set of tools is available for answering the user's question. Formatting instructions follow. Third come the tool definitions, written in JSON Schema. The user-specified system prompt, if there is one, is placed fourth, and the tool configuration closes the text. The API assembles all of this itself, and the assembled text is known as the tool use system prompt.